**Q: Grouped by product, `attributed_list_price` is null on the chat row. Why?**

claude.ai chat usage carries no request-level attribution, and `attributed_list_price` is built only from request-level attribution in Claude Code, Cowork and Office Agent. On the Claude API's Get Skill Usage endpoint (Claude Enterprise plan, `read:analytics` scope), the field is therefore null on `chat` product rows:

```
GET /v1/organizations/analytics/skills?date=2026-07-01&group_by[]=product
```

Dropping the grouping doesn't bring chat in. On ungrouped rows the field covers just the Claude Code, Cowork and Office Agent share, and it is null when no attributable usage exists. A skill used only in claude.ai chat has no list-price value here, though `estimated_overage_spend` does approximate chat spend in proportion to skill-invoking messages.